Marking a job as done when it was actually declined is a bug that can appear in apps on Claude Managed Agents, which is in beta for refusals. Take a ticket queue that closes an item whenever the agent's session goes idle without `"refusal"` as its stop reason. A safety classifier can refuse the turn while the stop reason reads `"end_turn"`, and the queue then closes an unanswered ticket. The cause is reading only `stop_reason.type` on the `session.status_idle` event. The fix is to also treat `stop_details.type` equal to `"refusal"` as a refused turn.